The founder of a small hearing aid fitting app registered the account with a free webmail address. His developer is about to accept Anthropic's healthcare agreement and wants the confirmation to reach her inbox as well.

On Claude Models on Google Cloud (Anthropic managed), accepting Anthropic's Business Associate Agreement (BAA) for HIPAA readiness triggers an emailed record to the address entered during account setup. One more address can be entered before accepting, and it must be in the same domain as the setup address. When the setup address uses a public email provider, as here, no second address can be added, so only the founder receives the record.

If any workspace has a customer-managed encryption key, Anthropic might not send the email; in that case she downloads the BAA from the **HIPAA compliance** card after accepting. HIPAA readiness is permanent once enabled.